A request sent straight from a browser to the Claude API can be refused even though it carries the required `anthropic-dangerous-direct-browser-access` header. Some settings on the organization or workspace cause this, and nothing in the Claude Console can be changed to override the block. Two settings that have this effect are HIPAA readiness and Legacy zero data retention, also called Legacy ZDR.